"Needs more documentation" is the only note a product counsel got back from the last review of a new AI rule, and he cannot hand that to anyone as a task.

Step 3 of the reg-gap-analysis skill, in the AI Governance plugin of Anthropic's claude-for-legal repository, is written to prevent that vagueness. For each requirement, Claude records what the regulation says, quoted or paraphrased, and what the company currently does according to the plugin's CLAUDE.md configuration file, the AI policy, the use case registry (the record of what AI the company runs) or assessment practice. It rates the gap as None, Partial or Full.

For a partial or full gap, the missing piece must be specific, such as "no human review step is documented for [use case category]", rather than "more documentation". Claude also notes the effort to close and the risk of non-compliance: penalty range, enforcement likelihood and reputational risk.